Translation strings for a mobile puzzle game live in dozens of files, one per language. The studio's tools programmer has Claude answer in a made-up format ("in file X, swap line 40 for this"), and a fragile parser applies the changes. Adding a new language file needs yet another convention.

The text editor tool on the Claude API is meant for work where Claude needs to read or edit files. With it, Claude views, creates and edits files through tool calls, which covers inspecting the French strings, correcting them and starting a Portuguese file.

It is a client-side tool. Anthropic defines its name, its schema and how Claude uses it, while the actual reading and writing goes through the studio's own implementation. Anthropic provides a reference implementation, so the programmer does not have to design that code from nothing.